**Q: Some of our developers match more than one policy on the Claude apps gateway. Can we have all the matching policies count, rather than just the first one?**

A: Claude Code 2.1.316 added a policy mode to the Claude apps gateway for this:

```
managed.policy_mode: layered
```

In layered mode, every policy that matches a developer applies, not only the first. Order still matters, because each matching policy is merged over the ones listed below it. A policy near the top of the list is therefore layered over matching policies further down.